# Questions and answers: why micro1 picked Claude

**Who is micro1?**
Anthropic's case study presents micro1 as a small North American company in the recruiting industry. It uses Claude through the Claude Platform to hold thousands of AI-powered technical interviews daily, so that companies can evaluate global talent and candidates get an unbiased interview with less pressure.

**Did micro1 consider other models?**
Yes. The company evaluated multiple AI models first, then selected Claude and cited three factors: technical understanding, ease of implementation and ethics.

**What did micro1 say about technical understanding?**
micro1 found Claude's understanding of technical concepts superior. Aruj Mahajan, Lead Engineer at micro1, put it this way: "Claude stands out for its general intelligence and ability to truly understand technical queries."

**Why did micro1 call the implementation straightforward?**
Mahajan pointed to the written guidance that his team worked from: "The documentation is very well presented, and the prompting guidelines helped us get exactly what we wanted."

**What part did ethics play?**
The third factor was that Claude's ethical foundation aligned with micro1's values. Sydney Levin, Head of Partnerships at micro1, said, "We really value Anthropic's commitment to ethical standards as a safety-minded research company."